Tomás maintains a data pipeline. He has Claude Code run a sandboxed download script that opens dozens of connections to two servers named with the command. He worries that every connection will trigger its own automated safety review and slow the job to a crawl, so he considers splitting the work up by hand.

He doesn't need to. In Claude Code's auto mode, where a classifier model reviews actions instead of the user, the classifier judges the hosts that a sandboxed command names together with the command itself in one review. After that review, Claude Code checks the command's connections against the approved hosts without calling the classifier again. Each of Claude Code's own classifier requests adds a round-trip before execution, but the connections of Tomás's script add no further classifier calls once the command and its hosts have been judged.